**I've looked all over Amazon Bedrock for a way to create a user profile for Claude. What am I missing?**

The profiles aren't created in Amazon Bedrock. You create them in an organization on the Claude API, or on Claude Platform on AWS instead, and then send their IDs on your Bedrock requests to attribute each request to an end customer.

Linking comes before sending. Every AWS account that sends user profile IDs to Amazon Bedrock must first be linked to the organization that creates the profiles. If a staging account and a production account both send IDs, both need a link. You can't unlink an account yourself, so settle on the organization before you begin.